Marcus, a high school chemistry teacher, believes his payment for a paid Claude plan qualifies for a refund under Anthropic's Terms of Service, but he can't find a button for it. The request goes through the support messenger inside his Claude account:

1. Log in and click his initials or name in the lower left corner.
2. Select "Get help," which opens a messenger on the right side of the window.
3. Click "Send us a message."
4. Click "Accept," then choose "Claude Refund Request."
5. Select a refund reason.
6. Follow the prompts that check refund eligibility.
7. If eligible, stay in the messenger to cancel and refund the plan.

This route applies to payments that the Terms of Service define as refundable. Other payments are non-refundable unless the law requires otherwise.